**I thought Claude for commerce was all about physical products. Does it model anything that expires, like seats or nightly rates?**

Two of the examples in the open-source Claude for commerce blueprint deal with time-bound inventory, both over fictional data. Travel gives customers date-bound inventory and an itinerary component, while its merchant portal has an occupancy calendar and rate moves that apply to a window of dates. Entertainment gives customers timed holds, waitlists, transfers, and a venue map, while its merchant portal covers event pacing and hold releases that add real capacity. For nightly rates, start with travel. For seats, start with entertainment.